A principal investigator in pharmacology has three recurring frustrations. He re-describes his research to Claude in each session, he falls behind on new publications, and whenever a new model appears he cannot tell whether it does his tasks any better. He is looking for training that leaves him with working tools.

The Claude Academy course "AI Fluency for Scientists (beta)" has learners build one thing for each problem. The first is a workspace where Claude already knows his research, so he stops explaining it. The second is an agent that finds the new papers in his field and reports to him every week. The third is a five-task benchmark that shows whether a new model is better at his work.

The course is meant for working scientists in the life sciences, needs no AI experience, and is in beta.